**Run endings in `Hooks:` log lines**

`Hooks:` lines in the debug log of Claude Code v2.1.296 or later state how a command hook's run ended. Besides `finished with status`, four other endings can appear, listed below. Some events use another format: on `Notification`, `SessionEnd` and `PreCompact`, among others, a command hook leaves a `completed with status` line that carries no duration.

```text
timed out after <N>ms
cancelled
moved to the background
failed to start
```